**Will a new access token fix this 404?**

*Claude Platform. A flagged message we sent with a user profile returns 404. I have the admin role, so I'm guessing my token went stale and I should sign in again.*

A fresh token gets the same result. In the Safety Cases API (beta), the type of credential decides whether a message sent with a user profile is readable. An access token can't read one, and the request returns a 404 error. Some Enterprise Admin API keys can read such messages, but only in some organizations, so holding that kind of key is no guarantee. With a key that can, send the message's user profile ID in the `anthropic-user-profile-id` header. Otherwise, use the message's Transcript file in the workspace's Case bucket, if it has one.